**Before I approve this, what can Anthropic's side actually do with our KMS key under the sample policy for Claude Platform on AWS?**

Four actions, split over two statements of the sample customer-managed encryption key (CMEK) policy, both naming the AWS service principal `aws-external-anthropic.amazonaws.com`:

- `AllowClaudePlatformOnAWSCrypto` permits `kms:Encrypt`, `kms:Decrypt` and `kms:GenerateDataKey`.
- `AllowClaudePlatformOnAWSDescribe` permits `kms:DescribeKey`.

Each statement sets `"Resource": "*"` and includes this condition:

```json
"ArnLike": {
  "aws:SourceArn": "arn:aws:aws-external-anthropic:*:<AWS_ACCOUNT_ID>:workspace/*"
}
```

The crypto statement also has a `StringEquals` condition listing compartment IDs. While reviewing, check that the principal matches that published name exactly. A principal name that arrived by email or chat should never be used.